`wimse://`, the subject prefix in the Claude Tag gateway sample, is the Workload Identifier URI form defined by the IETF WIMSE working group in draft-ietf-wimse-identifier. The sample holds it as a single named constant in `gateway/constants.py` and checks that scheme. A subject pin matches the full identifier exactly, as the draft specifies. The optional `organization_principals` mapping is a deliberate policy exception: it matches one organization's complete prefix, anchored at `/agent/`. The optional channel mapping does not match the identifier at all.